The lead developer of an online booking system for dental clinics wants to know whether her team keeps the code changes Claude Code proposes or throws them away. Her current method is searching git history for telltale commit messages, which shows nothing about changes that were declined.

Both halves of her question are answered by the Claude Code Analytics API, an Admin API endpoint at `/v1/organizations/usage_report/claude_code`. For productivity, it tracks sessions, lines of code added and removed, commits, and pull requests created using Claude Code. For tool usage, it reports acceptance and rejection rates for four Claude Code tools: Edit, MultiEdit, Write and NotebookEdit.

She can request one day at a time with `starting_at`, then read fields such as `num_sessions`, `lines_of_code.added`, `lines_of_code.removed`, `commits_by_claude_code` and `pull_requests_by_claude_code` alongside the per-tool acceptance figures.